Only a beta system message has a clear-at field under Claude API version `2026-10-21` in PHP and Ruby, and the enum for that field now lives on the same class. Ruby SDK v2 code that referenced `BetaMessageParam::ClearAt` should use `Anthropic::Beta::BetaSystemMessageParam::ClearAt`. PHP code needs the matching edit to its references, replacing `BetaMessageParam\ClearAt` with `BetaSystemMessageParam\ClearAt`.